**Q: I'm new to the Adspirer Social Ads plugin. Can it help me write the ads themselves, or only look at numbers?**

It helps with the ads too, through a skill called `adspirer-social-ad-creative`. That skill, part of Adspirer's Social Ads plugin for Claude, writes and refreshes ad creative for Meta and TikTok. You would use it for ad copy, for creative concepts, and for fatigue analysis. It also proposes tests, which are based on brand and performance evidence. So both new creative and a refresh of existing creative fall within what `adspirer-social-ad-creative` covers.